**Does hooking into outgoing Claude requests from Go mean forking the SDK? I'd like some code of ours to run around requests, and maybe swap the `http.Client` as well.**

A fork isn't needed, because the Anthropic Go SDK has an option for each of those jobs. `option.WithMiddleware` adds request middleware, and `option.WithHTTPClient` replaces the SDK's default `http.Client` with one that you provide:

```go
client := anthropic.NewClient(
	option.WithHTTPClient(&http.Client{}),
)
```

One concrete reason to replace the client is long waits. The default HTTP client waits at most 10 minutes for the response headers even when you've set a request timeout with `option.WithRequestTimeout()`, so waiting longer also requires your own client, such as `&http.Client{}`. Both options live in `github.com/anthropics/anthropic-sdk-go/v2/option`.